**Default model and model restrictions as spend levers**

The default model and model restrictions are two levers on spend in Claude Enterprise, and spend is one of the two main reasons to adjust them. Models use tokens differently, so they cost different amounts to run, and the most capable model is usually the most expensive place for routine work. The default steers most of an organization's spend, because most members run whichever model they see when starting a new task. A restriction works differently: it caps what a group can spend per interaction.